A city transit authority's rider chatbot cites timetables and fare rules pulled from its own index. The contractor who is moving it to Vertex AI reads an old integration note, "citations need a beta flag," and wonders whether the feature is still experimental.

The note refers to search result content blocks, which give retrieval-augmented generation (RAG) applications natural citations with proper source attribution. They began as a beta that used the header `search-results-2025-06-09`. On August 8, 2025, they left beta on the Claude API and Vertex AI, and the header was no longer required on those two platforms.

The contractor can use search result content blocks on Vertex AI without that header and delete the note. The August 8 change did not name Amazon Bedrock; the blocks became available there with no beta header on November 21, 2025.